An administrator at a game studio routes every developer's Claude Code traffic through an LLM gateway and has experimental betas turned off in managed settings, the settings an organization imposes on its users. Tomasz, the administrator, wants auto mode to use its server-side check on tool calls without turning betas back on.

Since Claude Code 2.1.319 the two can coexist. Behind an LLM gateway, this variable turns on auto mode's server-side check even when `CLAUDE_CODE_DISABLE_EXPERIMENTAL_BETAS` is set:

```
CLAUDE_CODE_AUTO_MODE_SERVER=1
```

Where the value is set matters in Tomasz's case. If managed settings set `CLAUDE_CODE_DISABLE_EXPERIMENTAL_BETAS`, they must set the `1` too. His studio's managed settings do set the betas variable, so he adds `CLAUDE_CODE_AUTO_MODE_SERVER=1` to those same managed settings.